Two attempts to restrict a token have failed for a recycling depot's developer. The first used `v1/data` and the second, out of frustration, used `/`.

Both are entries that the Claude Tag API (beta, available only to Claude Enterprise organizations) refuses in a credential's `path_prefixes`. A prefix must start with `/` and can't be `/` alone.

The corrected entry has two forms, because matching compares leading text. `/v1/data` matches any path that begins with those characters, so `/v1/data-2` gets the token too. `/v1/data/` matches paths below it but excludes `/v1/data` itself. The depot keeps billing records at `/v1/data-2` and wants Claude to reach only weigh-station paths under `/v1/data/`, so the slash version fits.

Path prefixes don't replace the service's own permissions. The developer should also limit the token at the weigh-station service.